**Respond to Review Case**

Respond to Review Case is a beta endpoint of the Claude API that sends the caller's conclusion on a review case. It is a POST request, with `{case_id}` standing for the ID of the case:

```http
POST /v1/compliance/review/cases/{case_id}/respond
```

The call has a permanent effect. A response closes the case, and a closed case can't be reopened.